Cell coverage is poor at the orchards where an irrigation assistant runs, and its event stream drops several times a day. The developer has started sketching a local database that would remember which valve commands are waiting, approved or finished, so that the Node process can pick up again.

Anthropic's reference custom tool loop for Claude Managed Agents in TypeScript already solves this. Custom tools are tools that the client executes for the agent. The loop derives each call's state from the session's own events and reads the session history when it starts. That lets it reconnect after a dropped stream or resume after the process restarts.

One consequence needs planning: a tool that was running when the process died runs again, so each valve command must be safe to repeat. The loop uses the beta sessions API and needs `@anthropic-ai/sdk` 1.19.0 or later.